**Q: I maintain an MCP SDK. If I add support for the Skills Extension, does my library need skill-specific helpers, or can users just call the resource methods themselves?**

Helpers are recommended. SEP-2640, the Model Context Protocol (MCP) Skills Extension proposal (created 2026-04-23, status Final), says SDK maintainers SHOULD provide convenience wrappers that express the underlying resource operations in terms of skills, which are directories containing a `SKILL.md` of workflow instructions. That advice belongs to the implementation guidelines, which are recommendations and not part of the normative specification.

The wrappers are meant to be thin. Each one is a single underlying protocol call with a fixed URI pattern. Their value is usability: server authors get an ergonomic way to declare skills, and client authors get an entry point they can easily discover.